Redoing the Azure setup is the wrong move once access has passed verification, even if the link didn't complete. In the Verification Portal for Claude Platform, leave that setup untouched. Anyone whose product serves Claude to their own customers should go to the account team and not try linking a second time; everyone else acts on the message shown. This guidance covers the case where the portal verifies an Azure subscription but doesn't link it.